An organization adopting AI needs a rule for which outputs a person must verify and which can go forward autonomously. Setting review requirements and accuracy thresholds draws that line. The component of an AI governance framework that does this is called quality standards in the Enterprise AI Transformation Guide from Anthropic, which discusses it in "Step 1: Lay the foundation."